**I assumed Claude Desktop always falls back to its built-in SSH client if the one we configured has a problem. True?**

Only in narrow cases. On a Windows device where `sshTransport` is `system-openssh` and `sshClientPath` names an OpenSSH client, the built-in client tries the connection for an SSH remote session in two situations:

- The named file exists, but Windows won't start it.
- The client gives no answer when Claude Desktop tests it.

Other problems get no fallback. If the device lacks the file, every SSH connection fails. If the client breaks a condition such as the required folder or version, connections fail with the card "Ask your IT team to fix the configured SSH program".